**A suspension ended. Can I release every held connection?**

*I follow Anthropic's Linked billing refresh sample, which flags a connection `on_hold` when its refresh token might have been used. Now that the suspension is over, I planned to reset them all.*

Release only those whose `hold_reason` is `invalid_grant`. A connection, the record tying a customer's Claude organization to your user profile, can be held for `lost` or `invalid_grant`. A `lost` hold covers cases such as a refresh with no usable answer or a process stopped mid-refresh, and it stays: sending that refresh token again can end the customer's link.

Field names vary by language. Python uses `on_hold` and `hold_reason`; TypeScript, Java and PHP use `onHold` and `holdReason`; C# and Go use `OnHold` and `HoldReason`. Linked billing is part of the Claude Platform OAuth beta.